Voluntary waiting remains common for Claude Fable 5.1 as a lead agent. Even in a coding harness that lets it continue while subagents run, the model still often waits for them. The lower time to completion on coding tasks is therefore an average across runs, and the savings come from those runs where the lead carries on with other work in the meantime.